**Decision Guide: Which Follow-Up Does Your Claude Itinerary Need?**

Once Claude has produced a day-by-day travel itinerary, the conversation can continue in several directions. Pick the follow-up by what you still lack.

| What you need | What to use |
|---|---|
| Customs, etiquette and practical knowledge before arrival | Research |
| The plan placed in your real schedule | Calendar events |
| Input from travel companions | A shared artifact or file |
| A more artistic document | Specific aesthetic instructions |

**Choose Research for local knowledge.** Research is the Claude feature that searches across multiple sources and returns a complete report. It fits questions about tipping culture, restaurant etiquette, how transit actually works and common tourist mistakes, where a single travel blog's take is too narrow.

**Choose calendar events for scheduling.** Claude is able to write event entries straight into your calendar. Ask it to add every activity from the itinerary to Google Calendar along with location details and event notes.

**Choose sharing for group trips.** Claude creates artifacts that can be shared, as well as files that open directly in workspaces such as Google Drive. Send the itinerary to your group and gather their input. Changes can then go one of two ways: edit the file yourself, or return to your chat with Claude for additional research or revisions.

**Choose aesthetic direction for appearance.** Ask Claude to move past its defaults and be specific. You might have it design as a creative director at a top branding agency would, pick a unique color scheme, and cut white space while keeping the pages readable.